# Decision Guide: Which Managed Agents Call Matches What You Want?

Start from the goal and pick the request. All paths are on `https://api.anthropic.com`, and the guide covers Claude Managed Agents over raw HTTP. "Common headers" means `Content-Type: application/json`, `x-api-key`, `anthropic-version: 2026-10-21` and the beta header `anthropic-beta: managed-agents-2026-04-01`.

**"The agent is heading the wrong way and I want it to stop."**
Interrupt the session. Send `POST /v1/sessions/$SESSION_ID/events` with the common headers and this body:

```json
{ "events": [{ "type": "user.interrupt" }] }
```

An interrupt is an event sent to the running session. It is not the delete operation.

**"I want to look at one session."**
Send `GET /v1/sessions/$SESSION_ID` with the common headers and no body. It returns the session's details.

**"I want the session gone."**
Use that same URL with the `DELETE` method, again with the common headers and without a body. Because only the verb separates reading from deleting, check it before you run the command.

**"I want what the agent produced."**
Files that the agent wrote to `/mnt/session/outputs/` during the session take two steps. List them with `GET /v1/files?scope_id=$SESSION_ID`, which sends the beta header, and then fetch each with `GET /v1/files/$FILE_ID/content`.

**"I want to send a local file to Claude Platform."**
This goes in the opposite direction and has a different format. `POST /v1/files` takes a form with a field named `file` instead of a JSON body, so it leaves out the JSON content type found in the common headers:

```bash
curl -X POST https://api.anthropic.com/v1/files \
  -H "x-api-key: $ANTHROPIC_API_KEY" \
  -H "anthropic-version: 2026-10-21" \
  -F "file=@path/to/file.txt"
```